**I'm an admin and I just changed our Claude Tag setup. I assume running threads pick up everything right away?**

Only some of it. A Claude Tag thread in Slack locks in its skills, plugins, and custom instructions at the moment it starts, and it keeps that set for as long as it runs. Edits to those three won't reach a thread that is already going.

Connectors and domain rules work differently. They are enforced on each request, so one that you add mid-thread takes effect in a running thread.

A new thread picks up every kind of change, so after any configuration change, start a new top-level thread.